# Decision guide: which Claude Code model control fits your goal

Claude Code offers several ways to set a model, and they differ in what survives the next launch.

| Goal | Control |
| - | - |
| A fallback that a saved choice can replace | `ANTHROPIC_DEFAULT_MODEL` |
| A model that returns at each launch | `ANTHROPIC_MODEL` |
| One exact version in the terminal | `/model` with a full model ID |
| A temporary escape from a project or managed setting | `/model` |

**You want a gentle default.** Set `ANTHROPIC_DEFAULT_MODEL=<alias|name>` on Claude Code v2.1.236 or later. It yields to the `--model` flag, `ANTHROPIC_MODEL`, a `model` value in any settings file, and an organization default model. Since `/model` saves your choice into the `model` field of user settings, a saved pick beats this variable on later launches too.

**You want the environment to win over saved picks.** Set `ANTHROPIC_MODEL`. With it set, the next launch goes back to that variable's model regardless of what you saved with `/model` in between.

**You want to stay on a specific version.** A newer model can replace your pick. In the terminal, prevent that by saving the full ID rather than an alias:

```text
/model claude-opus-5-5
```

**You want something other than what the project or your admin configured.** Running `/model` overrides a model set in project or managed settings. The override doesn't carry forward, because the project or managed value applies again in new sessions.

As a comparison, suppose you type `/model sonnet`, quit, and relaunch. If `ANTHROPIC_DEFAULT_MODEL=opus` is the only other thing configured, the new session starts on Sonnet. If `ANTHROPIC_MODEL=opus` is set instead, it starts on Opus.